**Do I need a paid plan for Claude Slides? And why can't my Enterprise coworkers see it?**

*I make decks in Claude Slides on my own account, but the people at my company, which is on Enterprise, say they don't have it.*

You don't need a paid plan. Claude Docs, Claude Slides, and Claude Design are available on Free, Pro, Max, Ultra, Team, and Enterprise plans. Enterprise differs in timing: the three turn on by default there on October 15, 2026. Before that date, an owner of the organization can turn them on in Organization settings > Artifacts, at claude.ai/admin-settings/artifacts. If your coworkers are looking before October 15, 2026, ask an owner to check that setting.